`managedSourcesBehavior` is read by Claude Code (v2.1.242 or later) from the managed source it would select under the default `"first-wins"` mode, or from a higher-ranked source that sets the key. To turn on merging of admin sources, set it in the highest-priority source you deploy:

```json
{
  "managedSourcesBehavior": "merge"
}
```

For a machine that doesn't receive server-managed settings, set the key in its MDM profile too. Use `"merge"` only where developers can't create or edit an MDM policy or managed settings file.